In the log of a self-hosted Claude Managed Agents (beta) worker, `something already exists at the memory store's path` reports that the location for mounting a memory store is occupied. There are two possible explanations. A different session sharing the filesystem may be using the path right now. Alternatively, the worker for an earlier session was killed before its teardown could run, and its directory was never removed. Sessions that share a store must be isolated from each other if you want them to run at the same time.